**Computing `sub` values and filling in the identity link**

A self-hosted Claude Managed Agents deployment identifies an agent in the `sub` claim of each workload authorization grant it signs. A Keycloak administrator builds that value by hand when linking a Keycloak user to the agent.

The recipe has three parts: the deployment's issuer URL with `wimse` written in place of `https`, the path `/issuers/default/agent/`, and the agent ID. A tenant ID from the operator, if there is one for that agent, replaces `default`.

Take an issuer URL of `https://agents.example.com` and two placeholder agents. The operator supplies no tenant for `AGENT_A` and the tenant ID `TENANT_1` for `AGENT_B`:

```
wimse://agents.example.com/issuers/default/agent/AGENT_A
wimse://agents.example.com/issuers/TENANT_1/agent/AGENT_B
```

Each value belongs on the **Identity provider links** tab of that agent's user, in a link to the deployment's identity provider:

| Field | `AGENT_A` |
| --- | --- |
| **Username** | `AGENT_A` |
| **User ID** | `wimse://agents.example.com/issuers/default/agent/AGENT_A` |

The short agent ID goes in **Username** only. **User ID** takes the full `sub`.

The link is the last of three steps. First the administrator creates the user and leaves it out of every group. Then, on the **Role mapping** tab, the user receives the roles of that agent's scopes and no others, although the `default-roles-` role that Keycloak adds may stay. The operator provides the ID and scopes for each existing agent. Subagents count separately: if `AGENT_A` has a subagent, that subagent needs its own user, its own roles, and a link built from its own ID.